# Worked example: planning a large summarization job on the Claude API

A team has a large backlog of product reviews to summarize with Claude, and nobody needs the results immediately. They map each stage of the job to a Claude API endpoint.

**Stage 1: see which models exist.** A call to `GET /v1/models`, the Models API, returns the available Claude models along with their details. The team chooses from that list.

**Stage 2: size the input.** Before sending a review to Claude, they count its tokens with the Token Counting API at `POST /v1/messages/count_tokens`. Knowing the count ahead of time helps them manage costs and rate limits.

**Stage 3: store shared material.** The job refers to one style guide in many calls. The Files API is built for files used across multiple API calls: `POST /v1/files` and `GET /v1/files` are its endpoints for uploading and managing them.

**Stage 4: choose how to send the work.** The Messages API, `POST /v1/messages`, sends messages to Claude for conversational interactions. This job is different, because it has high volume and can wait. The Message Batches API, `POST /v1/messages/batches`, processes large volumes of Messages requests asynchronously and reduces the cost by 50 percent. The team submits the backlog there.